**Q: One customer needs my agent with a different set of skills and a different system prompt. Is the approach to create the session and then patch those in?**

The order has to be the other way around. Once a Claude Managed Agents (beta) session exists, exactly two parts of its agent configuration can change: `tools` and `mcp_servers`. The `skills`, `system` and `model` values can't be altered by a session update.

To run that customer's session with values other than the agent's, supply agent configuration overrides at the moment you create the session. Settle `model`, `system` and `skills` before creation; tools and MCP servers can be adjusted later, as long as the session is `idle` and has no open workflow run.